The Ubuntu update requests in Claude Desktop on third-party (3P) come from the virtual machine that runs the shell commands of tasks, and they go to `archive.ubuntu.com`, `security.ubuntu.com`, or `ports.ubuntu.com`. They connect directly from the device and don't use the proxy that you configure. The `allowedEgressHosts` key, which controls what the agent's web-fetch and shell tools can reach, doesn't limit them either.